Aisha is a contractor fixing a login bug in a client's repository for one afternoon. She'd like Claude Code to test its fix, but she doesn't want to add configuration files to a project she'll leave tomorrow.

She can simply state the check in her prompt:

```text
run the auth tests after, and keep going until they pass
```

This approach needs no setup and works for any task, which suits a short engagement. It is also the least strict of the ways to give Claude Code a check, because Claude decides for itself when it's satisfied. Nothing outside the model enforces the instruction. If Aisha needed enforcement, a `Stop` hook, a script Claude Code runs when Claude tries to end its turn, would be the stricter option. Either way, she should ask to see the command and its output.